"Can I get organization-management rights without breaking the commands I already run?" asks the lead developer of a farm-equipment repair chatbot, who uses the `ant` CLI with the Claude API.

With `ant` 1.39.0 or later, this login does it:

```sh
ant auth login --profile admin --admin --base-url https://api.anthropic.com
```

The `--admin` flag adds `org:admin`, the OAuth scope (permission) for organization-administration endpoints, to the scopes a login already requests. Because it adds to them, other commands keep working. The exception is a profile that already stores `org:admin` alone: a profile's scope set persists, so the other commands don't keep working there.

The `--base-url https://api.anthropic.com` flag keeps the login off any proxy or gateway named in `ANTHROPIC_BASE_URL`. The server grants `org:admin` only if her role has it, and the login makes `admin` the active profile.